**In my own Vim setup I type `jj` to get out of insert mode. Can Claude Code's vim mode do the same thing?**

Yes. Claude Code has a setting called `vimInsertModeRemaps`, which maps a two-key sequence typed in INSERT mode to Escape. To make `jj` act as Escape, add this to your user settings file, `~/.claude/settings.json`:

```json
{
  "vimInsertModeRemaps": {
    "jj": "<Esc>"
  }
}
```

The key is unset by default, so no sequence is remapped until you add one. It also depends on vim editor mode being active: unless the `editorMode` setting is `"vim"`, the remap has no effect. Only user or managed settings can hold it.